**MCP tunnels carry one maturity level across models**

MCP tunnels, Claude Platform's link between a workspace and private Model Context Protocol (MCP) servers, are a research preview on every model. Moving a request from `claude-haiku-5-5` to `claude-opus-5-6`, or from `claude-sonnet-4-6` to `claude-fable-5-2`, leaves that status as it was. The tunnel is still provided "as-is," without any commitment on uptime, support or continuity.